Every month, the operations manager of an architecture firm opens one dashboard tab after another and then exports data to a spreadsheet, all to learn how the firm is using Claude. He would rather just ask. On the Claude Enterprise plan, Analytics Chat lets him do that. It is a feature in which a user puts a plain-language question about the organization's usage to Claude, instead of clicking through dashboard tabs or exporting data. He selects Analytics in the left sidebar of Claude, opens the Analytics Chat tab, and types the question as he would say it to a colleague. Claude answers with a chart, table or stat card and adds a short written summary.